How does a raw HTTP client tell where the words are in a streamed Claude Messages API reply, and when a block is finished? The words are in the `text` field of a `delta` whose type is `text_delta`, as in `{"type":"content_block_delta","index":0,"delta":{"type":"text_delta","text":"Hello"}}`. Completion is signalled by a separate Server-Sent Event that repeats the block's index, here `{"type":"content_block_stop","index":0}`. The two event names to handle are therefore `content_block_delta` for text and `content_block_stop` for the close.